A data analyst puts a small web dashboard in front of his local API, and every request from the page is refused. The Debugging Guide (`prompts/DEBUGGING_GUIDE.md`) in the archived `anthropics/riv2025-long-horizon-coding-agent-demo` repository, a prompt for the demo's coding agent, lists "CORS blocked" among its common issues and gives three checks.

The first is the backend CORS middleware, where the allowed origins are configured. The second is the list of allowed origins itself, which should include the frontend's local address, `http://localhost:<frontend_port>`, where `<frontend_port>` is a placeholder for the port that the frontend runs on. The third is preflight OPTIONS handling.

CORS also appears in the guide's integration advice for a frontend that can't reach the backend. There the guide adds testing the endpoint with curl first and checking the Network tab for the exact error.